**Q: Am I right that the audit in the claude-for-legal entity-compliance skill looks at more than whether our filings are late?**

A: Yes. The health audit, Mode 4 of the entity-compliance skill in Anthropic's corporate-legal plugin, is a review broader than filing status. This command starts it:

```
/corporate-legal:entity-compliance --audit
```

It covers five areas: filing compliance (overdue items and items with unknown status), entity health, good standing gaps, foreign qualification gaps and intercompany agreement gaps. Under filing compliance, the output counts overdue and unknown items and suggests running `--sweep`, the mode that walks through such items one at a time, to confirm the unknown ones. The audit ends with a numbered list of recommended actions, with the highest priority action first.